Vambe is a small software startup based in Chile that builds conversational AI for mid-sized businesses across Latin America. Its platform works directly inside WhatsApp and Instagram, where it automates sales conversations, qualifies leads, schedules appointments and completes transactions. To carry out those tasks, it connects to the tools a business already runs: customer relationship management systems (CRMs), booking tools and payment processors.